`assetBalance` is the TRES Finance GraphQL query that the `tres-recon-gaps` skill (TRES Finance plugin for Claude Code) uses to enrich reconciliation gaps with fiat values and on-chain balances. Claude passes it all IDs from the `reconciliation` results, after any asset filter has been applied. The skill flags one type detail as important: `id_In` expects `[String]`, not `[ID]`. Abbreviated to one result field:

```graphql
query GetAssetBalancesWithFiat($ids: [String], $limit: Int, $currency: String) {
  assetBalance(id_In: $ids, limit: $limit, currency: $currency, excludeUnderDelegation: true) {
    results {
      id
    }
  }
}
```

Variables: `{"currency": "usd", "ids": ["<id1>", "<id2>", ...], "limit": 200}`